**What does my server actually do when someone clicks "Sign in with Claude"?**

*New to OAuth. I'd like the big picture before writing code.*

Sign in with Claude (in beta) has your back end run five steps on every click:

1. Redirect the browser to Claude with a Proof Key for Code Exchange (PKCE) code challenge, the hash of a random value called the code verifier.
2. After the user signs in and approves, the browser delivers a callback with a one-time `code`, `state` and `iss`. Check `state` (the random value you stored) and `iss` (the sign-in's issuer).
3. Send the code and the code verifier to `auth.claude.com`, which returns an ID token.
4. Validate that ID token.
5. Create the user's account in your product, or link an existing one.